**Q: My `PreToolUse` hook returns `"allow"` and I have an allow rule, yet Claude Code won't wave through certain `rm` commands. Why?**

Neither an allow rule nor a `PreToolUse` hook `"allow"` approves a critical-path removal. Claude Code also doesn't auto-approve these in any permission mode, `bypassPermissions` included:

- Recognized `rm` and `rmdir` critical-path removals
- Bash commands flagged `Dangerous rm operation not ruled out`

There are three exceptions to know. The auto mode classifier, the model that reviews actions in auto mode, decides some of these commands. The sandbox's auto-allow mode can approve some removals in inline scripts. And in `bypassPermissions` mode, which is meant only for isolated containers and VMs, you can turn off the prompt for dangerous `rm` commands.